Warehouse managers using a shift-scheduling chatbot keep asking why it put a given worker on nights. The developer, running Claude Fable 5, looks in the response for readable reasoning to show them and finds none.

That is the default. Claude Fable 5 and Claude Mythos 5 launched on June 9, 2026 with `thinking.display` defaulting to `"omitted"`, the same as Claude Opus 4.8, Claude Opus 4.7, and Claude Mythos Preview. Setting `display: "summarized"` in the request's `thinking` settings returns readable thinking summaries, which the chatbot can show to managers.

Two limits apply on these models. The raw chain of thought is never returned, so a summary is the most the developer can display. And because the chatbot holds multi-turn conversations, it must pass thinking blocks back unchanged when it continues on the same model, with no trimming or rewriting.